**Is the portal's linking flow the same for every AWS account, whatever we plan to use it for?**

No, two goals call for a different starting point. The usual way to link an AWS account for Claude user profiles begins under **Linked accounts** in Anthropic's Verification Portal. If you want Enterprise Frontier Safeguards or zero data retention (ZDR) for that AWS account, always start its link from AWS instead of from the portal. Ask your Anthropic account team how to do that. Decide which route applies before anyone begins, since you can't unlink an account yourself, and linking can end access that Anthropic already gave the account, such as a data retention exemption.